**Competitor ads in Hermoso Ad Research: Meta only, right?**

No, there are three sources. Hermoso Ad Research, a plugin in the Claude marketplace, reads competitors' running ads in the Meta, Google and LinkedIn ad libraries. It can also handle the step before that, which is finding out who a brand's competitors are. So you can start from a brand, get its competitors, and then look at what those companies currently have running across the three ad libraries. The plugin is read-only, and using it requires a Hermoso account, which is free to start.